Leaving Claude Sonnet 5.5 in the advisor role breaks a Claude API request once the main model becomes Claude Sonnet 5.6: the result is a 400 error. Choosing a supported advisor resolves it, and one valid choice is Claude Sonnet 5.6 advising itself. This restriction is among the breaking changes in Claude Sonnet 5.6 and concerns the advisor tool, a feature that is in beta.